**Telling apart two sessions with the same name**

Two Claude Code sessions on your machine can share a name, which makes the name alone a poor guide to which is which. If they run in different directories, the working directory printed for each one settles the question. That detail is displayed only when the session you are looking from has no Remote Control connection. You find it in the rows for local sessions in the `/list-agents` output.